A freelance illustrator on Claude's Free plan kept telling her siblings and studio friends to try Claude, and she wondered whether all that word of mouth could earn her a higher plan without paying for it. During its run, the Claude 4 Invite Contest fit that situation. It was a referral sweepstakes in which existing Claude users invited friends and family to try Claude 4, which Anthropic then called its newest and most powerful AI model. The prize was four months of the Max plan for the Claude apps, valued at $400. Referrals did not buy the prize outright. Each new user who signed up through her link and sent at least one message gave her an entry in a random drawing. She also had to be 18 or older and located in an eligible country or region.